Two rejections awaited code carried over from Claude Sonnet 5. Naming Claude Sonnet 5, Claude Opus 4.7, or Claude Opus 4.8 as the advisor was refused by the advisor tool. Forcing tool use, which is what the `tool_choice` types `any` and `tool` do, came back as a 400 error. Both were breaking changes of Claude Sonnet 5.5, announced with its launch on September 28, 2026.